**FDA reporting in Anthropic's clinical trial protocol skill**

Anthropic's clinical trial protocol skill makes FDA reporting of serious adverse events (SAEs) the sponsor's responsibility. Sponsors submit Investigational New Drug (IND) Safety Reports for drugs (21 CFR 312.32) or Investigational Device Exemption (IDE) reports for devices (21 CFR 812.150). Fatal or life-threatening unexpected related SAEs need an initial report in 7 calendar days and follow-up in 15 days. Other unexpected related SAEs are due in 15 calendar days, and the IND/IDE annual report summarizes SAEs. Suspected Unexpected Serious Adverse Reactions (SUSARs), which are serious, unexpected and related, get expedited reporting, and investigators at all sites are notified.